Starting from an empty root module, a developer who wants Terraform to manage Claude API resources has to say which provider to install and which organization it works for. The minimal HCL below does both for the beta provider. The version shown is a placeholder for whichever minor release is newest on the Terraform Registry.

```hcl
variable "organization_id" {
  type = string
}

terraform {
  required_providers {
    anthropic = {
      source  = "anthropics/anthropic"
      version = "~> 0.3.0" # use the newest minor version
    }
  }
}

provider "anthropic" {
  organization_id = var.organization_id
}
```

The variable's value reaches the provider through `provider "anthropic"`.